A bot's login can be missing from one list or present on another, and either keeps Claude Code's PR Steward from starting on that bot's github.com pull request, even though the repository's `steward:` block in `.claude/skills/steward/SKILL.md` names the bot. An Owner of the Claude organization corrects the list, and a `@claude steward` comment follows. The login needs adding when **Runs for** is set to **Listed users only**, and it needs removing when it appears under **Excluded users**.